**Handing a client a specific provider**

You have built an OpenTelemetry `TracerProvider` in PHP and want one Anthropic SDK client to trace its Claude API calls with exactly that provider. The choice is made when the client is constructed: open the `openTelemetry` options array and store the provider object under `tracerProvider`. Here the provider prints spans to the console.

```php
use Anthropic\Client;
use OpenTelemetry\SDK\Trace\SpanExporter\ConsoleSpanExporterFactory;
use OpenTelemetry\SDK\Trace\SpanProcessor\SimpleSpanProcessor;
use OpenTelemetry\SDK\Trace\TracerProvider;

$tracerProvider = new TracerProvider(
    new SimpleSpanProcessor((new ConsoleSpanExporterFactory())->create()),
);

$client = new Client(openTelemetry: ['tracerProvider' => $tracerProvider]);
```